Reading a million tokens from the cache costs $0.50 on Claude Opus 4.7, one tenth of the $5 charged for a million regular input tokens on that model. Putting tokens into the cache costs more than ordinary input: $6.25 per million for the 5-minute write and $10 per million for the 1-hour write. These three rates make up the prompt caching prices for Opus 4.7 specifically, and some other Claude models bill reads at a smaller share of their input price.